**Briefing: Triggers and Reach in the Claude Code GitHub Action Roadmap**

**Subject.** Four items from ROADMAP.md in Anthropic's repository anthropics/claude-code-action, the plan that took the beta of the Claude Code GitHub Action toward `v1.0`. The action answers questions and implements code changes on GitHub pull requests and issues. These four items concern who or what can start Claude and what Claude can work on once started.

**What can start Claude**

- *Bot accounts.* "Support triggering @claude from bot users" was intended to let automation and bot accounts invoke Claude. This entry appears struck through in the roadmap.
- *API-triggered events.* Support was planned for the `workflow_dispatch` and `repository_dispatch` events. The stated aim was to dispatch Claude on events triggered via API, whether those came from other workflows or from other services. This entry is not struck through.

**What Claude can work on**

- *Several repositories.* Cross-repo support was planned so that Claude could work across multiple repositories in a single session.
- *Workflow files.* Another item, "Ability to modify workflow files", would let Claude update GitHub Actions workflows along with other continuous integration (CI) configuration files.

Neither of these two entries is struck through.

**Caveat.** All four entries come from a beta-era plan, and the maintainers noted that it could change with user feedback and development priorities.